**What happens to my history if compaction goes wrong in the Go tool runner? Will it try again by itself?**

There are two failure cases in the Anthropic Go SDK's tool runner when you compact with `CompactBeforeNextTurn()` under the `compact-2026-09-04` beta.

In the first, the API responds without a summary. The runner writes a warning to stderr and leaves your message history unchanged.

In the second, the compaction request itself fails. The error is returned to your code, and the runner does not retry the compaction. If you continue the run and still want the history summarized, schedule it again yourself:

```go
runner.CompactBeforeNextTurn(anthropic.BetaCompactionConfigUnionParam{})
```